To start a Zoom video session in plain JavaScript with the prebuilt Zoom Video SDK UI Toolkit, a page needs the library, its stylesheet and a DOM element to hold the session. The quick start in the Zoom plugin's `ui-toolkit/web` skill takes the library from `@zoom/videosdk-zoom-ui-toolkit` and the CSS from a path under `@zoom/videosdk-ui-toolkit`. The element and a `config` object holding the session settings are then passed to `joinSession`.

```javascript
import uitoolkit from "@zoom/videosdk-zoom-ui-toolkit";
import "@zoom/videosdk-ui-toolkit/dist/videosdk-zoom-ui-toolkit.css";

const container = document.getElementById("sessionContainer");

// config is the object that holds the session settings
uitoolkit.joinSession(container, config);
```